Some findings in a marketing report do not show up in the metrics by themselves: hidden patterns, audience behavior, creative or content themes that resonated, and outside influences like seasonality, news or competitive moves. Others concern movement over time, including the week-over-week or month-over-month trend, inflection points and their causes, seasonal or cyclical patterns, and results against benchmarks or targets. The performance-report skill in Anthropic's Marketing plugin files the first group under Insights and Observations and the second under Trend Analysis.